**`UserPromptSubmit` and typed commands**

`UserPromptSubmit` in Claude Code sees a typed skill or custom command exactly as entered. For `/deploy staging`, the hook's `prompt` field holds that line, not the expanded skill content. In the VS Code extension, `prompt` can have your open file's path or selected text ahead of the command, so a hook that inspects only the start of the string can miss it. Matching on a command's name or arguments is the job of the `UserPromptExpansion` hook.